Three leak cases exist for a Claude Enterprise research preview MCP tunnel whose page says "Use connect tokens for this tunnel" or shows a **Beta token**. The first is a Beta token that could be exposed. The second is a Tunnels API key, cluster, host or Owner's account that could be exposed. The third is anything else that could be exposed. They aren't alternatives to pick from: follow each one that applies to the incident.